A chat channel at a game studio has started receiving security scan notifications, and Tomasz, the build engineer, can't find anyone who remembers setting them up. He knows the address the messages are sent to and little else.

Tomasz can trace them in the Claude Compliance API activity feed, which records a `claude_code_security_webhook_created` activity when a Claude Code Security outbound webhook is created:

```
GET /v1/compliance/activities?activity_types[]=claude_code_security_webhook_created
```

Each record has a required `url`, which he matches against the address he knows, and a required `webhook_id`, the webhook's tagged ID. The `actor` field shows who created it. The optional `scan_project_id` holds the tagged ID of the scan project and is null for organization-wide webhooks, so a null there tells Tomasz that the webhook wasn't tied to one project.